A group can have more members than a seat tier has free seats, and Claude for Government began warning administrators about that mismatch in release 2026.12.02.1. The comparison is between the group's member count and the tier's free seats. The warning shows when an administrator maps such a group to the tier on the **Group mappings** page.